# How to Add a Prompt to a Python FastMCP Server

These steps add a prompt, a reusable set of messages for Claude, to a Model Context Protocol (MCP) server written in Python with FastMCP. They assume that the server file already has its `mcp` object and `Field` available.

**1. Import the message types.** Prompts need the `base` module in addition to the FastMCP import.

```python
from mcp.server.fastmcp import FastMCP
from mcp.server.fastmcp.prompts import base
```

**2. Decorate a function.** Place `@mcp.prompt` above it with a `name` and a `description`, and annotate the return type as `list[base.Message]`.

**3. Declare the parameters.** Each one is a typed function argument whose `Field` carries a description of the value.

**4. Build and return the text.** An f-string inserts the parameter values, and `base.UserMessage` wraps the result as a user message.

Steps 2 to 4 together produce this function:

```python
@mcp.prompt(
    name="format",
    description="Rewrites the contents of a document in Markdown format",
)
def format_document(
    doc_id: str = Field(description="Id of the document to format"),
) -> list[base.Message]:
    prompt = f"""
Your goal is to reformat a document to be written with markdown syntax.

The id of the document you need to reformat is:

{doc_id}
"""

    return [
        base.UserMessage(prompt)
    ]
```

The prompt text is shortened here, and a finished version would carry more detailed instructions.

**5. Try it out.** Open the MCP Inspector, go to its Prompts tab, select `format`, and enter a value for the required `doc_id` parameter.